A treasury analyst at a mid-sized bank uses Claude during the workday and wants to know whether there is a ready-made add-on for capital and markets regulation, since her questions jump between banking rules, trading rules and insurance rules.

One listing that matches is Pyvar Regulatory, a plugin in the Claude marketplace at claude.com/marketplace/plugins/pyvar-regulatory. It offers 30 functions, and the listing's headline names the frameworks they cover: Basel III/IV, FRTB, ICAAP/SREP, MiFID II, EMIR, Solvency II and CRR2. All seven come in a single plugin, which suits someone whose work crosses several regimes. To get it, she opens the Pyvar Regulatory listing and uses the "Add to Claude" link, which opens in a new tab.